When a class is called `UserService`, a CLAUDE.md line saying that it handles user operations adds nothing, because the class name already says so. Advice like "Always write tests for new features" or "Use meaningful variable names" fails for a different reason: it is universal and says nothing about the particular project. Both kinds of entry, obvious code information and generic best practices, are marked as bad additions in the CLAUDE.md Update Guidelines of the claude-md-improver skill in Anthropic's claude-plugins-official repository.